One of the two certificates listed for a ski resort's connection between Claude and its lift-pass database lapsed months ago. The developer assumes that the lapsed entry no longer counts.

It does count. A Claude Enterprise MCP tunnel allows two certificate authorities (CAs), and it's full when **Certificates** on the tunnel's page lists two that aren't revoked, including expired ones. The developer goes through these cases in order and takes the first match:

1. A replacement is partway done, and setup didn't stop at the limit of two certificates. Continue it with the old fingerprint from your records, and make no room.
2. Two clusters, or two Docker Compose first hosts, each use one of the CAs. Remove one install.
3. Anything else. Revoke an unused certificate.

With a single install and no replacement under way, the resort lands on the third case.